Worked scenarios for invoking a Claude Code plugin agent appear as prose bullets of the form `- **[Scenario A].** [Description]`, with the scenario name in bold, under a `## When to invoke` heading. A "You are..." opening comes before them and "Your Core Responsibilities" follows. The plugin-dev AI-Assisted Agent Generation Template puts all of this in the `systemPrompt` field of the JSON configuration that Claude is asked to produce.